**A leftover connection from the pilot**

Last year a dental-lab software company ran a trial under a separate Anthropic organization. Now Viktor wants the same AWS account attached to the production organization and is refused. He is thinking of scheduling a daily reminder to try again.

The reminder would be wasted. Claude Platform's Verification Portal shows "This account is already linked somewhere else" because a cloud account can be linked in only one place at a time, and repeating the attempt changes nothing.

Viktor should first check whether another of his company's organizations holds the link, and the trial organization is the obvious place to look. Moving the account from there to production then goes through the account team or Anthropic support.